A translation agency's agent prepares a daily queue of glossary updates. The model behind it is due for retirement, and one of its helper agents was archived last week. The developer wants the right order of repairs so the daily job comes back cleanly.

The job is a scheduled deployment in Claude Managed Agents (beta), which runs one fixed version of an agent on a cron schedule. Moving it off an archived subagent (the helper) or a retiring or retired model takes three steps:

1. Update the agent. Remove or replace the archived subagent, or make the agent changes for the model.
2. Update the deployment, passing the same agent ID again in `agent` (`Agent` in C# and Go). The deployment keeps its old version until this happens.
3. Unpause the deployment if it is paused, shown here in the Python SDK:

```python
client.beta.deployments.unpause(deployment.id)
```